A customer who wants to leave a good review should produce a response from Claude that looks like this, with no greeting or extra commentary around it:

```text
<summary>The user seeks information in order to leave positive feedback.</summary>
<intent>Support, Feedback, Complaint</intent>
```

One sentence describes the request, and the category label comes after it. Anthropic's example prompt for ticket routing obtains this shape by asking first for the `<summary>` and then for the `<intent>`, and its closing lines repeat that order and tell Claude to return those two items alone.